A technical writer, Owen, has a pile of material for a new Claude Code plugin skill: an overview, long API notes, a few runnable snippets and a checking tool. He needs to decide which folder each piece belongs in.

Plugin-dev's skill-development skill answers with progressive disclosure, the practice of keeping the main file small and loading detail only as it is needed. Its checklist assigns each kind of content a home:

- Core concepts go in SKILL.md.
- Detailed docs go in references/.
- Working code goes in examples/.
- Utilities go in scripts/.

A fifth item ties them together: SKILL.md must reference these resources. Owen therefore keeps the overview in SKILL.md, files the API notes under references/, puts the snippets in examples/ and the checking tool in scripts/, then adds pointers to all three folders in the main file.